**I'm new to Workload Identity Federation. I set my rule ID and token path, but the Anthropic SDK says credentials are missing and never tries an exchange. What did I skip?**

From your list, probably the organization ID. With no active profile, the SDK needs three pieces from the environment before it exchanges your identity provider's JWT for an Anthropic token:

1. `ANTHROPIC_FEDERATION_RULE_ID`, the `fdrl_...` ID of your federation rule.
2. `ANTHROPIC_ORGANIZATION_ID`, your organization's UUID, shown on the Organization page in the Claude Console.
3. The identity token, through either `ANTHROPIC_IDENTITY_TOKEN_FILE` (a path) or `ANTHROPIC_IDENTITY_TOKEN` (the literal JWT).

If any of the three is unset, you get the missing credentials report. Set all of them, or configure a profile instead.